**I handle several clients with the AI Governance plugin. Out of the box, could a skill working on one client's matter read another client's files?**

According to the matter-workspace skill in the ai-governance-legal plugin (Anthropic's claude-for-legal repository), it should not. The practice-level CLAUDE.md contains a `Cross-matter context:` flag, and its default value is `off`. With the flag off, the skill states that a skill working in matter A "never reads" files in `matters/B/` for any other matter B. It calls this "the confidentiality guarantee the setting exists to provide." The rule covers every other matter folder, and it holds for as long as the flag stays `off`.